# Questions and Answers: Sending Versus Receiving in Zoom Video SDK for Web Events

The Zoom Video SDK for Web marks direction differently from one event to another. These answers draw on the events reference in the Zoom plugin for Claude.

**How does a share size event show direction?**
`share-content-dimension-change`, fired when share dimensions change, passes numeric `width` and `height` with a string `type`. The values are `'received'` and `'sended'`, so a comparison must use the spelling `'sended'`.

```typescript
client.on('share-content-dimension-change', (payload) => {
  if (payload.type === 'sended') {
    // sending side
  }
});
```

**How do video statistics show it?**
They use a boolean. In `video-statistic-data-change`, the `type` is fixed at `'VIDEO_QOS_DATA'`, and `data.encoding` is true for send and false for receive. The remaining fields are `width`, `height`, `fps`, `bitrate`, `avg_loss`, `max_loss`, `jitter` and `rtt`.

**What does the audio counterpart contain?**
`audio-statistic-data-change` has `type: 'AUDIO_QOS_DATA'`, and its `data` lists `encoding`, `bitrate`, `avg_loss`, `max_loss`, `jitter`, `rtt` and `sample_rate`.

**How do chat file transfers show it?**
Each direction has its own event. Both `chat-file-upload-progress` and `chat-file-download-progress` report `fileName`, `fileSize`, `progress` and `status`, and they differ as follows.

| | Upload | Download |
|---|---|---|
| Status type | `ChatFileUploadStatus` | `ChatFileDownloadStatus` |
| Other party | `receiverId` | `senderId` |
| Optional field | `retryToken` | `fileBlob` (a `Blob`) |
| Extra required field | None | `fileUrl` |